A developer at a game studio is defining types for the JSON her service receives when it lists the organization's Claude keys. She needs to know the top-level fields and which of them can be null.

The Claude API's List API Keys endpoint (`GET /v1/organizations/api_keys`, in beta) returns four fields:

- `data`: an array of `BetaAPIKey` objects, the keys themselves
- `first_id`: a string or null, the first ID in `data`
- `last_id`: a string or null, the last ID in `data`
- `has_more`: a boolean that says whether more results exist in the requested page direction

Her types should allow null for `first_id` and `last_id`. She should also read `has_more` relative to the direction she is paging: after a request with `before_id`, it describes results further back.